The Objectives and Endpoints rows of the Synopsis in the clinical-trial-protocol skill (Anthropic's anthropics/healthcare repository) are bulleted lists with set counts. Objectives holds 1 primary objective, 2-4 secondary objectives, and 1-3 exploratory objectives if applicable. Endpoints holds 1 primary endpoint with measurement timing, 2-5 secondary endpoints with timing, and exploratory endpoints if applicable. Under each list the skill adds the instruction "Must match Section 4 exactly".